The `id` field in the response of the Claude API's Delete Invite endpoint (`DELETE /v1/organizations/invites/{invite_id}`) is deprecated. It still appears and holds the ID of the Invite as a string, but code should read `invite_id` instead. The two fields always match, as this response shows:

```json
{
  "id": "invite_015gWxCN9Hfg2QhZwTK7Mdeu",
  "invite_id": "invite_015gWxCN9Hfg2QhZwTK7Mdeu",
  "type": "invite_deleted"
}
```